Error messages from an MCP server's tools should be clear and actionable, and they should be formatted consistently whichever tool produced them. Anthropic's mcp-builder skill meets both aims in its Python MCP server guide with a single function. It converts an exception into a string that starts with "Error:", such as "Error: Request timed out. Please try again." That function has the signature below.

```python
def _handle_api_error(e: Exception) -> str:
```